The brand team at an architecture firm asked Mei to put a navy strip with a clickable help-desk address at the top of Claude Desktop on 3P (third-party mode).

The `banner` key (since version 1.7196.0) covers it, provided `enabled` is true. Its `text` is a single line of at most 200 characters, truncated on overflow. An optional `linkUrl`, which must be an HTTPS URL, turns the text into a link. Colors are six-digit hex values (#RRGGBB): `backgroundColor` defaults to #F5F5F5 and `textColor` to #000000.

```json
{
  "banner": {
    "enabled": true,
    "text": "Need help? Visit the help desk",
    "linkUrl": "https://example.com/help",
    "backgroundColor": "#1B2A4A",
    "textColor": "#FFFFFF"
  }
}
```

Both colors are applied exactly as configured and are not theme-adapted. Had Mei changed only the background, the default black text would have sat on navy, so she sets the pair together.